Rewriting what Claude is told about a team's tools takes one Python SDK call, but Slack sessions already in progress don't receive the rewrite; only later sessions do. The guidance lives on a Claude Tag Bundle, a named set of access with optional instructions, and replacement text must satisfy the rules for Bundle instructions. With an Enterprise Admin API key that has `write:claude_tag`, a Claude Enterprise organization sends the text through the beta `bundles.update` method and can read it back from the result:

```python
client = anthropic.Anthropic()

updated = client.beta.organization.claude_tag.bundles.update(
    "capp_011CZkZjLP1cWxj5EtMmdgbq",
    instructions="Look for an open issue before you file one.",
)

print(updated.instructions)
```